**Q: Deploy failed. Our code or the deploy tooling? How does the On-Call Kit tell them apart?**

The deploy-rollout triage reference in anthropics/oncall-kit, a fictional worked example, separates "our change is bad" from "the deploy machinery is bad" by checking the deploy system's own error rate and queue, not just your service's. Its example query, where `{{metrics}}` stands for the team's metrics source, is:

```
(query: {{metrics}} → deploy.pipeline.state, deploy.queue.age)
```

A later check says to pull the full log of one representative failed deploy from the log store instead of trusting the summary line. The stated reason is that deploy "failures" are frequently admission/policy rejections or quota errors masquerading as code problems.